Claude Code manages prompt caching, the reuse of request content that the API has already processed, on its own; it stays in effect unless the user disables it. Knowing how it works is still useful, because certain actions invalidate the cache. After such an action, the next response arrives more slowly and costs more while the cache is rebuilt.